**`client.beta.files.list()` (Anthropic TypeScript SDK, beta)**

`client.beta.files.list()` lists files through the beta Files namespace of the Anthropic TypeScript SDK. Version 0.122.0 (2026-08-27) made it return a `BetaFileMetadataPageCursor`, which is a `PageCursor<BetaFileMetadata>` with `data` and `next_page`. The earlier return type was `BetaFileMetadataPage`, with `data`, `has_more`, `first_id` and `last_id`. `FileListParams` switched to `page` and `ids` from `before_id` and `after_id`. Auto-pagination with `for await` was unchanged, so a loop like this one needed no edit:

```ts
for await (const file of client.beta.files.list()) {
  console.log(file);
}
```